**Our autocomplete-style feature feels sluggish. Good enough reason to turn Claude's thinking off, right?**

A feeling isn't enough yet. Drop the request to `low` effort first and time it. If that short task still measures too slow at `low` effort, you have one of the two cases for turning off thinking on the Claude Messages API. The other case has nothing to do with speed: code that was built and tested with no thinking can stay that way until you're able to test it again. Outside those two, lowering effort is the better move. Should your measurements justify it, set `thinking.type` to the value your model takes: `"disabled"` on Claude Haiku 5.5 or `"between_tools"` on Claude Sonnet 5.5, each at `high` effort or lower.